In a capacity spreadsheet for a spreadsheet-formula helper, the developer gives Claude Opus 5.6 and Claude Opus 5.5 one row each for `speed: "fast"` requests and adds the rows together. A third row lists Claude Opus 5 as extra room for quick replies.

The sum double-counts. Requests with `speed: "fast"` use fast mode, and on platforms where both models have fast mode, Claude Opus 5.6 and Claude Opus 5.5 share one fast mode rate limit. Fast traffic to either model draws on the same allowance, so the two rows should be merged. Going over that limit returns a 429 error with a `retry-after` header.

The third row needs a note: fast mode is in research preview for Claude Opus 5. The organization's limits appear on the Rate limits page in the Claude Console. Fast mode isn't available on Claude Platform on AWS.